**Agent Skills and repeatable workflows**

Agent Skills provide AI agents with repeatable workflows. A skill is a folder whose `SKILL.md` file tells an agent how to perform a specific task, and when that task has multiple steps, the skill turns it into a procedure that is consistent and auditable. Repeatable workflows are one of three benefits of the open format, alongside domain expertise and cross-product reuse.